At a game studio, an engineer wants the infrastructure code to look up who belongs to the studio's Claude Platform organization, replacing a hand-kept list of teammates. After the change, a colleague browsing Terraform's saved records finds coworkers' email addresses there and asks how they arrived.

The lookup brought them in. The Anthropic Terraform provider, which is in beta, offers two data sources for organization members: `anthropic_organization_user` and `anthropic_organization_users`. Using either one places members' names, emails, and roles into Terraform state, the record that Terraform keeps for a configuration.

This happens in addition to what state normally holds for organization resources, such as the workspace and service account layout and the federation issuers and rules. Before adding either data source, the engineer should expect that everyone who can read the state will also be able to read those member details.